`last_results` is a dict in Anthropic's Python loop for async tools on the Claude Messages API. Keyed by `tool_use_id`, it holds the results in the last `user` message while no stored response from Claude follows it, and it is cleared when a response is stored. New results join that same message, and a newer result of a call overwrites the older one. Overwriting is correct when a final result follows a first running result. Loops that send progress updates need different rules.

```python
def add_results(results):
    if last_results:
        messages.pop()
    for result in results:
        last_results[result["tool_use_id"]] = result
    messages.append({"role": "user", "content": list(last_results.values())})
```